**Q: A call in the Zoom Video SDK for Linux returned 8. What is that, and what are the other low-numbered codes?**

In the `ZoomVideoSDKErrors` enum, 8 is `ZoomVideoSDKErrors_Call_Too_Frequently`. The Linux API reference in the Zoom plugin for Claude (`anthropics/knowledge-work-plugins`) lists the general codes from 0 through 10, followed by `Unknown` at 100. Success is 0, and every name carries the `ZoomVideoSDKErrors_` prefix. Nearby values that are easy to confuse are 7 for an invalid parameter and 10 for an unsupported feature. The general entries read:

```cpp
ZoomVideoSDKErrors_Success = 0,
ZoomVideoSDKErrors_Wrong_Usage = 1,
ZoomVideoSDKErrors_Internal_Error = 2,
ZoomVideoSDKErrors_Uninitialize = 3,
ZoomVideoSDKErrors_Memory_Error = 4,
ZoomVideoSDKErrors_Load_Module_Error = 5,
ZoomVideoSDKErrors_UnLoad_Module_Error = 6,
ZoomVideoSDKErrors_Invalid_Parameter = 7,
ZoomVideoSDKErrors_Call_Too_Frequently = 8,
ZoomVideoSDKErrors_No_Impl = 9,
ZoomVideoSDKErrors_Dont_Support_Feature = 10,
ZoomVideoSDKErrors_Unknown = 100,
```